**Which behavior do two MCP peers get from a Stable extension?**

The negotiated protocol revision decides it. Whatever was defined for an older protocol revision stays intact, since later extension revisions are forbidden (MUST NOT) from altering it. Breaking changes arrive solely in a new extension revision tied to a core protocol revision, normally under the existing identifier. The single case that calls for a new identifier is when old and new behavior have to exist side by side within one protocol revision. SEP-3392 (Extension Lifecycle, created 2026-09-25) sets this compatibility rule for Stable Model Context Protocol extensions.